During a storm, a ski resort's guest-help agent stops answering questions about lift status. The on-call developer's first instinct is to issue a new token for the lift-data service.

The error type says whether that would help. The agent runs on Claude Managed Agents (beta) and reaches lift data through an MCP (Model Context Protocol) server. Its `session.error` event has the type `mcp_connection_failed_error`, which covers these causes:

- the server could not be reached, because of a network error, a timeout, or an HTTP failure unrelated to authentication;
- the organization turned off the MCP connector, which an admin can do in the Claude Console (a setting that Amazon Bedrock lacks).

Credential problems use a separate type, `mcp_authentication_failed_error`. So the developer should leave the token alone, check the health of the server named in `mcp_server_name`, and ask whether an admin disabled the connector.